**If a memory store hits its maximum, does the whole thing lock up? I'd expect reads and edits to break too.**

They keep working. A Claude Managed Agents memory store (beta) that holds 10,000 memories, its limit, rejects only the creation of new ones. Everything already stored can still be read and edited.

Both ways of adding a memory fail at that point:

- Your own call to `POST /v1/memory_stores/{memory_store_id}/memories`, which is `client.beta.memory_stores.memories.create()` in Python and Ruby, `client.beta.memoryStores.memories.create()` in TypeScript, and `client.Beta.MemoryStores.Memories.New()` in Go.
- The agent's file write to an unmapped path, meaning a path that doesn't correspond to an existing memory.

So having the agent write the new file instead of calling the API doesn't get around the cap.